# Session lifecycle questions for multiagent orchestration in Claude Managed Agents

Multiagent orchestration lets the agent in a Claude Managed Agents session hand work to other agents or consult an advisor model for guidance. These answers cover what happens to a session over time.

**What is needed before the first session?**
Requests need the `managed-agents-2026-04-01` beta header, as the feature is in beta regardless of model. It is offered on the Claude API, Amazon Bedrock, Claude Platform on AWS and Claude Models on Google Cloud (Anthropic managed). Amazon Bedrock is limited to the `coordinator` type of the `multiagent` block and has no advisor models.

**Does advisor usage stay flat as a session grows?**
It doesn't. Every consultation passes along everything in the primary thread's conversation so far. A consultation near the end of a long session therefore consumes more input tokens than an early one.

**Will a running session pick up a move to `multiagent_20261001`?**
No. Updating the agent from `coordinator` to `multiagent_20261001` has no effect on sessions that are already there. Start a fresh session once the update is done to get the new configuration.

**How long is a transcript kept?**
Until you delete it. Sessions are stateful resources, so their transcripts persist.

**Is the feature eligible for zero data retention (ZDR)?**
It is not, apart from self-hosted Managed Agents under Legacy ZDR. The endpoints concerned are `/v1/agents`, `/v1/sessions` and `/v1/environments`.

**What about HIPAA?**
Multiagent orchestration is not eligible, and the same is true of all other Managed Agents sub-features.